# Practice problems: the Claude Tag API

These exercises concern the Claude Tag API, the beta (`experimental-claude-tag-2026-10-21`) with which Claude Enterprise organizations configure and audit Claude Tag, Claude's role as a teammate in Slack.

**Problem 1.** An Enterprise organization has zero data retention. Which HTTP methods can it send to this API?

*Solution.* Only `GET` and `DELETE`. Zero data retention counts as a restricted compliance configuration, and organizations with one can't use any other method.

**Problem 2.** A developer removes the wrong channel from Claude Tag and wants to reverse the removal. What can be done?

*Solution.* The removal can't be reversed. It deleted the channel's sessions along with its memory.

**Problem 3.** A teammate proposes saving the Enterprise Admin API key in a configuration file in the repository and sending a copy to another team. Evaluate the plan.

*Solution.* Both parts are wrong. The key must stay out of source control and must not be shared. It belongs to the organization and remains usable after its creator has gone.

**Problem 4.** A channel's instructions add to its workspace's instructions. Can you conclude that `guest_policy` and `reply_mode` combine in the same way?

*Solution.* No. Every Claude Tag setting has its own inheritance rule, along with its own values and limits, so one setting's behavior doesn't predict another's.

**Problem 5.** A channel's `settings` object shows `"enabled": null`. Is Claude off there?

*Solution.* Not necessarily. `settings` holds only what the channel stores, and `null` here means the channel inherits whether Claude is on.